**Q: In the k12-lesson-differentiation skill, one shared item can have a teacher version and a student version. What actually shows up on each page?**

Such an item is a faceted value in the `shared` block of `differentiation.json`, shaped like this:

```
{teacher: …, student: …, stimulus?: [blocks]}
```

Anthropic's k12-lesson-differentiation skill orders the pieces differently by audience. A student page renders the `student` facet and then any `stimulus` blocks. On a teacher page, any `stimulus` blocks come first, followed by the teacher facet as plain script, and finally the student facet appears as one "Students see" line.